**Q: Been away from Node for a while. Don't I have to wrap the Claude call in an `async function main()` before I can use `await`?**

The Claude API TypeScript quickstart uses no wrapper. Its setup runs `npm init -y` and `npm pkg set type=module` first, then installs the Anthropic TypeScript SDK:

```bash
npm init -y
npm pkg set type=module
npm install @anthropic-ai/sdk
```

In `quickstart.ts`, the SDK comes in through `import Anthropic from "@anthropic-ai/sdk"`, and `await client.messages.create(...)` sits at the top level of the file:

```typescript
import Anthropic from "@anthropic-ai/sdk";

const client = new Anthropic();

const message = await client.messages.create({
  model: "claude-opus-5-6",
  max_tokens: 1000,
  messages: [{ role: "user", content: "Describe a lighthouse in two lines." }]
});
```

Start the program with `npx tsx quickstart.ts`.